**Amazon Bedrock and Claude Platform on AWS: Claude Messages API requests compared**

Amazon Bedrock and Claude Platform on AWS both accept Claude Messages API requests signed with AWS SigV4, using an access key, a secret key and a session token. Their example curl requests differ in these points:

| | Amazon Bedrock | Claude Platform on AWS |
|---|---|---|
| Host | `bedrock-mantle.$AWS_REGION.api.aws` | `aws-external-anthropic.$AWS_REGION.api.aws` |
| Signing service name | `bedrock-mantle` | `aws-external-anthropic` |
| Path | `/anthropic/v1/messages` | `/v1/messages` |
| Model ID | `anthropic.claude-opus-5-5` | `claude-opus-5-5` |
| `anthropic-workspace-id` header | not sent | sent |

The `--user` option and the `x-amz-security-token` header are written identically in both examples.